Months ago Yuki connected her agency's Claude for Government tenant to its identity provider using OpenID Connect (OIDC). Now a teammate documenting the setup asks her to open the admin page and read him the secret she entered.

She can't read it from there. The OIDC section of the Identity and access page takes two application credentials. **Client ID** is the application ID that the identity provider assigned when the app was registered. **Client secret** is the secret that the provider generated for that same application. Claude for Government stores the secret securely and never displays it again once the form is saved. Both values originate in the identity provider, so her teammate's document should record that, rather than point to the Claude for Government page as a place to look the secret up.